Claude Mythos 5.2 belongs in a Claude API request only when the calling organization has been verified through one of Anthropic's verification programs. The Cyber Verification Program is one such program. Its ID is `claude-mythos-5-2`. Every other organization should send `claude-fable-5-2`, which selects Claude Fable 5.2. The two names refer to the same model, so capabilities, limits, per-token pricing and API behavior are identical under either ID.